When a resolved support ticket turns out to concern a topic that no article covers, that gap calls for a fresh knowledge base article. The same is true when a new feature or product area has to be documented, when one article has taken on too many topics and needs splitting, or when another audience needs the same information explained in a different way. These are the "create new" conditions in `/kb-article`, the article-drafting skill of the customer-support plugin in Anthropic's knowledge-work-plugins repository.